The team's own records become necessary in a Claude Enterprise MCP tunnel leak check when an install that once connected to the tunnel gives an unhelpful answer. Say its certificate authority (CA) fingerprint comes back blank, or an Owner searches **Certificates** and cannot match what was printed. The proxy can be using an old CA that the command doesn't show, so the old fingerprint is looked up in those records and placed on the list of expected CAs.